A gateway that accepts HTTP requests and starts one stdio Model Context Protocol (MCP) subprocess for each session must still decide which subprocess receives each request. Without `Mcp-Session-Id`, it needs its own correlation key: a header that the gateway issues, a cookie or the authenticated principal. The gateway operator has to design this at the transport layer, because SEP-2567, the sessionless MCP proposal created on 2026-03-11, identifies this as the remaining gateway case but specifies no replacement.